Input tokens are where the cost of an uploaded file shows up on Claude Platform. A developer can upload a PDF, list the stored files and delete one without paying for those calls. Including that PDF's content in a Messages API request is different, because the content counts as input tokens on the bill. This split between free upload, list and delete operations and billed message content is how the Files API is priced.